**How committed is Sett to Claude? Is it a side experiment or something deeper?**

By the account of Sett's CTO, it goes deep into the company's design. Yoni Blumenfeld, CTO and Co-Founder, said in Anthropic's case study: "The trust we've built in Claude's capabilities and consistency has led Sett to make foundational architectural decisions based on its technology." He added, "We believe that Claude is the way to win." In that case study, Opus 4.5 was the core model in Sett's system for producing playable ads, the interactive mini-games used to acquire users for mobile games.